"Eight trends defining how software gets built in 2026," Anthropic's article of January 21, 2026, concluded that the shift to agentic coding, in which engineers coordinate AI agents that write code, relies on active collaboration. Anthropic called this a critical nuance that emerged from studying how developers actually work with AI. The article said AI serves as a constant collaborator, but that using it effectively requires supervision, validation and human judgment.